**Questions and answers: private plugin marketplaces in Cowork**

*What did Anthropic announce, and when?*
On February 24, 2026, Anthropic introduced enterprise updates to Cowork and plugins. They included private marketplaces for distributing plugins across an organization, easier building and customization of plugins, added admin control over marketplaces and connectors, new plugins and connectors for a wider range of job functions, and Claude working across Excel and PowerPoint.

*What does a marketplace distribute?*
It distributes plugins, which Anthropic says turn Claude into specialized agents for every role and department. Each one is a simple, portable file system owned by the customer.

*Do plugins work only in Cowork?*
No. They work across Cowork and anything built on the Claude Agent SDK. Anthropic says this makes it easy to create private marketplaces across teams and with industry experts.

*How do admins control which plugins a team can access?*
The update provided org-specific marketplaces, per-user provisioning, auto-install, and private GitHub repositories as plugin sources, the last of these in private beta.

*What changed for connectors, the links to a team's existing tools?*
Anthropic improved the connector directory, streamlined the admin controls, and made it easier to manage which connectors come bundled into plugins.

*Can admins see how their teams use Cowork?*
Yes. OpenTelemetry support, added in the same update, lets them track usage, costs, and tool activity across teams.

*Had other companies built plugins?*
As of the announcement, Slack by Salesforce, LSEG, S&P Global, Apollo, Common Room, and Tribe AI were among the companies that had built plugins for joint customers to explore.